# Briefing for reviewers of `/comps` output

The `/comps` command in the financial-analysis plugin of Anthropic's anthropics/financial-services repository has Claude build a comparable company analysis. The repository states that its agents draft analyst work product for review by a qualified professional, with every output staged for human sign-off. The command's own requirements give a reviewer concrete things to verify.

**What should arrive.** Delivery consists of two items: an Excel (.xlsx) file holding the analysis, and a summary. The summary should say why the peer group was selected, point out who trades at a premium and who at a discount, and give median multiples for reference.

**Time periods.** The pre-delivery quality checklist requires consistency across companies. Either all figures are LTM (last twelve months) or all are FY (fiscal year), so a workbook that mixes the two fails this item.

**Statistics.** Each metric in the Operating Statistics section should show Maximum, 75th percentile, Median, 25th percentile and Minimum, and the Valuation Multiples section should show the same five. In the command's output template these are Excel formulas built on MAX, a quartile function, MEDIAN and MIN.

**Cell hygiene.** Three spreadsheet items on the checklist read as follows:

```
- [ ] All formulas reference cells (no hardcoded values)
- [ ] Cell comments on all hardcoded inputs with sources
- [ ] Blue = inputs, Black = formulas
```

A blue cell should therefore hold an input, with a comment giving its source if it is hardcoded, and a black cell should hold a formula that points at other cells.

**Plausibility.** The final checklist item is that sanity checks pass, which the command defines as margins being logical and multiples being reasonable.